Felipe runs a small agency and wants a recurring job in the cloud that uses a tool server he already set up on his laptop. On an older version of his coding tool, the scheduling command answered with three words, "No MCP connectors", although his MCP server was configured and working.

Claude Code 2.1.251 improved `/schedule` for this situation. In place of the bare "No MCP connectors" message, it explains that MCP servers configured in Claude Code can't be attached to cloud routines.

The improvement is to the explanation, and the limit it describes still holds. When Felipe runs `/schedule` on 2.1.251, he learns that his configuration is not the problem: a server configured in Claude Code can't be attached to a cloud routine, and he has to plan the routine without that attachment.